Marek's release notes page updates by itself when he starts the job by hand, but it stays stale when his deploy script starts the same job.

The job is a Claude Code cloud scheduled task, a research preview feature that can start on a schedule, from an API call, or from a GitHub event. Marek's runs use Accept edits mode, and the page is an artifact that Claude published. In Accept edits mode, publishing or republishing an artifact without asking is reserved for runs started by the task's schedule or by **Run now**. When an API trigger or a GitHub trigger starts the run, Claude either asks first or can't make the change.

Marek can open the run from the task's detail page to answer a prompt or see what Claude couldn't change. Runs in auto mode follow different rules, in which a classifier model allows or blocks the publish.